To boot one runner per queued session instead of keeping a static set of replicas, a Claude Code self-hosted environment needs something that notices waiting sessions and something that starts a runner. The operator supplies the starting part as a `spawn-runner` hook. Noticing is handled by polling Anthropic for queued sessions that no runner can take, and the subcommand that polls and calls the hook is:

```bash
claude self-hosted-runner orchestrator
```

Runners started this way are called on-demand runners. Team and Enterprise plans have self-hosted environments in public beta.